Session outputs in an Anthropic Terraform provider (`anthropics/anthropic`) configuration fall into two groups. A Managed Agents session requires the agent's `id` and the `environment_id`. It can optionally name the agent's `version`, the `vault_ids`, and memory stores to mount, which go in `resources`. Output whichever of these five values you use, then pass them to the SDK's method for creating a session.